Phrases like "sign today", "send for DocuSign" or "need this before market open" count as irreversibility signals, but they halt a board consent only if the action is also a major one-off. That category covers M&A, financing, dissolution, capital structure changes, change-of-control provisions, director elections tied to a financing or M&A, material real estate transactions, and any action bound for a future financing or M&A data room. Neither condition suffices alone. Together they trigger the "Major action + urgency = stop" gate in the written-consent skill of the corporate-legal plugin, from Anthropic's anthropics/claude-for-legal repository.